**Delete chat: a worked call and its response**

Delete chat in the Claude Compliance API (Claude Enterprise only) takes the chat ID in the URL and a Compliance Access Key in `x-api-key`. It permanently removes the chat, all of its messages, and any attached files. The key must have `delete:compliance_user_data`, and the call should be run only with explicit authorization.

```bash
curl --fail-with-body -sS -X DELETE \
  "https://api.anthropic.com/v1/compliance/apps/chats/claude_chat_01H5CWunD7RpVJ5bHa8RCkja" \
  -H "x-api-key: $ANTHROPIC_COMPLIANCE_ACCESS_KEY" \
  -H "anthropic-version: 2026-10-21"
```

A successful request returns this body:

```json
{
  "id": "claude_chat_01H5CWunD7RpVJ5bHa8RCkja",
  "type": "claude_chat_deleted"
}
```